A market-research startup emails a client "Your analysis has started" whenever its agent's bulk job reports that it is running. One client got the email twice: once in the morning, and again after an operator raised the spending cap.

That repeat is expected for dynamic workflow runs in Claude Managed Agents (beta). Runs pause when the session reaches its budget, the spend cap set at session creation, and they resume when the budget is raised or removed. `workflow_run.status_running` is sent again on each such resume. The developer records which `workflow_run_id` values have already been announced, sends the email only for the first event, and treats later ones as resumes.

The event does not mark every kind of resume. After an interrupt, a resumed run might not send `workflow_run.status_running`, so code that waits for it there could wait in vain.